# Worked example: an extension author updates Claude Code

Dana maintains a Claude Code plugin and a mod, and she updates from an older build to 2.1.327 (November 17, 2026), which also brings her the additions of 2.1.326 (November 16, 2026).

She begins by listing her plugins:

```bash
claude plugin list
```

A note says that the `homepage` field in her `plugin.json` is malformed and was ignored. Version 2.1.326 added that note for malformed fields such as `author` or `homepage`, and it shows in `/plugin` too. She corrects the field.

Next she turns to the mod, whose display uses `Box` and `Text`. Version 2.1.326 added three options that she can now use:

- `overflowX="scroll"`, which belongs on a `Box`
- `maxLines`, which belongs on a `Text`
- `wrap="clip"`, which also belongs on a `Text`

To clean up, Dana opens `/plugin` and starts removing a test marketplace, the place some of her plugins were installed from. The confirmation question stops her. Since 2.1.327 it says that the settings and saved data of that marketplace's plugins are deleted. One of those plugins holds data she wants, so she declines.

Finally she checks an MCP server in `/mcp` and finds no numbers beside the actions. Version 2.1.327 gave local, remote and agent servers one shared layout with menus that end in Back, and it removed the numbering outside screen reader mode. She moves with the arrow keys and confirms with Enter.